Marguerite, a contractor building a booking site, sees no sign of Claude anywhere among her pull request's checks. She asks for a review in a comment, a 👀 reaction appears on it, and she assumes feedback is on the way.

She made the right first move and drew the wrong conclusion. In Code Review, the Claude Code feature for reviewing pull requests, the absence of a **Claude Code Review** check run means no review started, and the first step is to comment `@claude review`. The 👀 reaction, however, doesn't confirm that a review is coming. The evidence to look for is a check run titled **Code review queued...** or **Code review in progress...**. If none appears, she checks the possible causes: Code Review being off for the repository, the comment's placement, her write access, and the budget.